Grace manages Slack for a software studio and has configured how long messages are kept. Now that staff talk to Claude in channels, a developer asks her whether those exchanges follow the same rules as other Slack messages.

They do. When people converse with Claude in Slack, the workspace's own Slack retention policies apply to the messages in Slack. The policies that Grace has set therefore cover those messages too.

She adds two related points to her answer. Conversations started with Claude in Slack don't show up in claude.ai chat history, since each platform keeps its own history. And if a person disconnects, their Slack conversations with Claude are deleted within 30 days.